**Q: We run a coding agent with Claude's advisor tool. To shorten advice, should we use the token cap or just ask nicely in the prompt?**

Choose by whether you need a guarantee. In the Messages API, `max_tokens` on the advisor tool definition (type `advisor_20260301`, beta) is a hard ceiling on the advisor model's output, so it fits when cost or latency needs a guaranteed bound. A brevity request in the user message is soft:

```text
(Advisor: please keep your guidance under 80 words. I need a focused starting point, not a comprehensive plan.)
```

Use that prompt line, alone or together with the cap, when you want to bias the advisor toward short answers without risking a mid-thought cut. The two methods are not exclusive.